The timestamp on a shared member-owned plugin's record is not always the date of the original sharing. It starts as the time the share was given and moves to the time of the change when the owner later edits the share in claude.ai. The Claude Enterprise Plugins API reports this value as `granted_at`. It sits beside `plugin_id` and `target`, where a named recipient appears as `{"type": "organization_member", "user_id": "user_..."}`. Together these fields form the object whose `type` is `plugin_share`.